**Pinned snapshot, alias, model ID: same thing or not? Which doc explains it?**

Read "Model IDs and versioning" in the Claude Platform docs. That single page explains how model IDs, aliases, and pinned snapshots each work, so you don't need a separate reference for each term:

https://platform.claude.com/docs/en/about-claude/models/model-ids-and-versions

A model's own overview page gives you only the literal strings that identify it. For Claude Fable 5.1, for example, the model ID is `claude-fable-5-1` on the Claude API and `anthropic.claude-fable-5-1` on Amazon Bedrock. When your question is about the concepts behind such strings rather than the value to paste, "Model IDs and versioning" is the page to open.